**Pointing the Claude in Office bootstrap example at your own Entra tenant**

To serve Claude in Office bootstrap responses for a real organization, the reference server has to be told which Entra tenant it belongs to. The tenant's GUID goes into the `TENANT_ID` environment variable. If you don't know it, a script looks it up from your company email, which you put in place of the sample address. After dependencies are installed and the variable is set, `python app.py` starts the Python bootstrap reference server from the anthropics/financial-services repository.

```bash
pip install -r requirements.txt
python get_tenant_id.py you@yourcompany.com
export TENANT_ID=<your-tenant-guid>
python app.py
```